An advisor with six annual reviews this week loses his evenings twice over, first preparing for each conversation and then working out what to do after it.

Claude for Financial Advisors, a plugin for Claude Cowork, has a skill for each side. The `pre-meeting` skill prepares a complete client review meeting prep document. He gives it a household name or email and a timeframe, which can be quarterly, annual or ad hoc. Afterward, the `post-meeting` skill takes the meeting from the meeting-intelligence tool or the CRM, the firm's client relationship system (for example Zocks or Wealthbox), and turns it into next-best-action follow-up with no drafting required. If anything is to be written back to an external system, the advisor approves it.